Guardrails for AI coding agents can account for a developer's role and group once Claude Code activity is tied to a real identity. That attribution comes from Endor Labs AI Governance, which retrieves the users, roles, and groups of a Claude Enterprise organization through the Claude Compliance API. Before connecting it, the organization's Primary Owner must enable the API, since no other role can turn it on.